Four levels of Zoom Phone outbound calling exception rules have their own APIs: account, site, user and common area. Related APIs deal with outbound calling countries and regions, such as Get site level outbound calling countries and regions, and with caller ID, such as Add customized outbound caller ID phone numbers. For sub accounts, the classic Zoom OAuth scope that carries all three groups is `phone:master`, per the partner-built Zoom plugin's reference in Anthropic's knowledge-work-plugins repository.